Two spare machines sit in the back office of a public library: a Windows desktop and a Linux server whose administrator compiled Bash into `/usr/local/bin`. The library's developer wants a Claude agent that tidies catalog records to run its shell commands on one of them.

Claude Managed Agents (beta on the Claude API and Claude Platform on AWS, header `managed-agents-2026-04-01`) supports this through a `self_hosted` environment, served by a worker process that runs the agent's tools on your own host. Workers need Linux or macOS, which rules out the Windows desktop.

The Linux server qualifies only once Bash exists at exactly `/bin/bash`. The worker's `bash` tool launches that path directly and never searches the `PATH`, so the copy in `/usr/local/bin` doesn't count, even though typing `bash` in a terminal finds it. Check the exact location before starting the worker:

```bash
ls -l /bin/bash
```